**`quote-build` and rates typed into a run**

The `quote-build` skill in Claude for Manufacturing tells Claude not to use a rate that someone types into the current run. Claude is to say that the rate is not on file and to avoid repeating the number. It then offers the `onboarding` skill's "update our labour rate," which saves the rate with a name and date for every later quote.